Late on a Friday, a support engineer stares at an empty settings file for her first Claude Code extension and worries about which fields she has to fill in. The manifest, `.claude-plugin/plugin.json`, needs very little, according to the minimal plugin example in the plugin-structure skill of the plugin-dev plugin (repository anthropics/claude-plugins-official). The example lists "Minimal manifest" as its first key point and uses only the required `name` field. Its sample hello-world plugin has this entire manifest:

```json
{
  "name": "hello-world"
}
```

She can write the same one-field object with her own plugin's name. Version, description and author are treated in the example as metadata to add later, when extending the plugin.